To carry customers' Claude Platform traffic under Enterprise Frontier Safeguards (EFS), a new workspace made in the Claude Console needs up to three selections. Both storage settings point to your bucket, the **Enterprise Frontier Safeguards** option is selected, and your customer-managed key is picked only if you use one. You reach these choices by opening the Workspaces page and following **Create workspace**.